**Q: My hook validates the same files over and over. Is there a way to remember recent results?**

The hook-development reference in Anthropic's plugin-dev toolkit for Claude Code shows a caching pattern. It hashes the file path with `md5sum` to name a cache file, and if that file is younger than 300 seconds (5 minutes), it prints the stored result and exits 0:

```bash
cache_key=$(echo -n "$file_path" | md5sum | cut -d' ' -f1)
cache_file="/tmp/hook-cache-$cache_key"

if [ -f "$cache_file" ]; then
  cache_age=$(($(date +%s) - $(stat -f%m "$cache_file" 2>/dev/null || stat -c%Y "$cache_file")))
  if [ "$cache_age" -lt 300 ]; then  # 5 minute cache
    cat "$cache_file"
    exit 0
  fi
fi
```

The age uses `stat -f%m`, falling back to `stat -c%Y`. With no fresh entry, the hook validates, then writes its result, such as `{"decision": "approve"}`, to the cache and prints it.